Typing a `•` character or a `\n` into a script may look like a quick way to get a bullet or a new line in a Word file, but neither is the right method. A bullet comes from a `numbering` config with `LevelFormat.BULLET`, and a break in the text comes from starting another `Paragraph`. Two structural requirements go with these: every `ImageRun` needs its `type:` (for example `"png"` or `"jpg"`), and a `PageBreak` has to be placed within a `Paragraph`. All four are docx-js (npm `docx`) pitfalls named in Anthropic's docx skill for Claude.